The competitive-analysis skill in the Market Researcher plugin of Anthropic's financial-services repository includes two content checks on how slides are built. One reads "Slide titles state insights, not topics", and the other reads "Charts are real chart objects". Claude is told to confirm both before finishing a competitive landscape deck, alongside the other content checks on citations and fiscal periods in the same quality checklist.